Sending the same prompt twice, once for the text and once for the HTTP headers, is how a bakery's order-confirmation bot currently works. A single call can deliver both.

In the Anthropic TypeScript SDK, chaining `.withResponse()` onto `client.messages.create()` resolves to an object with two fields. `data` is the parsed message, and `response` is the raw `Response` from `fetch()`:

```typescript
const { data, response } = await client.messages
  .create({
    max_tokens: 1024,
    messages: [{ role: "user", content: "Confirm the cake order." }],
    model: "claude-opus-5-6"
  })
  .withResponse();

console.log(response.headers.get("X-My-Header"));
console.log(data.content);
```

For a regular request like this one, the body is read and parsed before the method returns. With `stream: true` or a file download, the body isn't read first, and `data` is the unread stream or `Response`. An error status causes an `APIError` to be thrown.